A customer-support widget posts the shopper's question to a Claude Managed Agents session and then starts listening for updates. Now and then the first updates are missing from what the widget displays.

Stream-first ordering solves this: open the session's SSE (Server-Sent Events) stream before sending any events. The stream delivers only events that occur after it opens. It does not replay current state or historical events, so a late listener has no catch-up on that connection.

In TypeScript, with `openStream` and `sendMessage` as the app's own helpers for `GET /v1/sessions/{id}/events/stream` and `POST /v1/sessions/{id}/events`:

```ts
// Correct - open the stream, then send
const stream = await openStream(sessionId);  // opens SSE connection
await sendMessage(sessionId, text);
```

Awaiting the connection first means the widget is already listening when the question triggers activity in the session.